`jose` is a Node.js JWT library that fits the checks for Claude Code self-hosted session tokens (public beta, Team and Enterprise plans). It handles fetching the JSON Web Key Set (JWKS), caching it, and selecting the key by `kid`:

```typescript
import { createRemoteJWKSet, jwtVerify } from "jose";

const JWKS = createRemoteJWKSet(
  new URL("https://api.anthropic.com/v1/code/.well-known/jwks.json")
);

const { payload } = await jwtVerify(jwt, JWKS, {
  issuer: "ccr",
  audience: EXPECTED_POOL_ID,
  algorithms: ["ES256", "ES384", "ES512"],
});
```

`jwt` is the token without its `sk-ant-cc-` prefix, and `EXPECTED_POOL_ID` is your `ccpool_...` environment ID. Check `ccr:role` afterward. In Python, `PyJWT` serves the same purpose with its built-in JWKS client.